**What a `max_tokens: 1` warm-up leaves behind**

A `max_tokens: 1` request, which some applications send to warm the Claude prompt cache, produces a single-token reply that the application then discards. `max_tokens: 0` is preferred wherever the Messages API request allows it: nothing is generated, no output tokens are billed, and the intent is unambiguous. The zero value is rejected with `stream: true`, extended thinking (`thinking.type: "enabled"`), structured outputs (`output_config.format`), a `tool_choice` of type `any` or `tool`, and inside Message Batches. A cache write is still charged if the prefix is not already cached.